**Asking which TestDino organization or project is wanted**

A question to the user about which TestDino organization or project they want is reserved for one case: Claude has already called `health`, TestDino's tool for confirming connection status, organization access and project access, and the correct target remains ambiguous. When no ambiguity is left after the call, the question is skipped. This condition is set by a skill in the TestDino plugin, kept in the anthropics/claude-plugins-community GitHub repository, whose name is `testdino-health`.